Mid-tournament, an esports league's bracket service breaks, and the staff fixing it discover that their everyday Claude access is too narrow. An admin spends the first twenty minutes working out who should be allowed what.

Claude Enterprise organizations can settle that question ahead of time. An incident-responders group is provisioned in advance with a custom role that grants the broader access. When an incident starts, the responder is added to the group, and the membership lasts only for the duration of the incident. When the league's incident system marks it closed, `DELETE /v1/organizations/rbac_groups/{rbac_group_id}/members/{user_id}` removes the member again.

This step applies only if responders need wider access. It sits alongside a temporary cap raise made through the Spend Limits API, and both changes are rolled back at the close. One Admin API key can serve both if it has the scopes of every API it calls.